A command-line utility for freelancers turns notes into finished documents through Claude. Its author hard-coded a few format names from memory and would rather have the program check what it can really request.

The formats come from Agent Skills, bundles of task-specific instructions and files that Claude loads when relevant, such as Anthropic's pre-built `pptx`, `xlsx`, `pdf` and `docx`. The Claude API lists the available skills at one endpoint, which needs no beta header:

```
GET /v1/skills
```

After choosing a skill, the utility names it in a Messages API request through `container={"skills": [{"type": "anthropic", "skill_id": "<id>", "version": "latest"}]}`. The same `client.messages.create(...)` call in Python must include `tools=[{"type": "code_execution_20260521", "name": "code_execution"}]`, since skills run through code execution in the container.